Getting people across a company to actually use a new tool is much harder than deploying it, in Anthropic's view. Deployment is described as the easy part of the job. Anthropic makes this argument about Claude Cowork at the start of "Driving Claude Cowork adoption at scale," a chapter of its guide "Deploying Claude across your organization" that goes on to describe a month-by-month rollout.